**Q: I'm new to utilization review and our team is testing Anthropic's prior authorization skill. Once it has recommended something, what happens next? Can a person still change it?**

A person can. In the Prior Authorization Review Skill from the anthropics/healthcare repository, the second subskill, Decision & Notification, starts by loading the assessment that Subskill 1 (Intake & Assessment) produced. It then confirms the recommendation or allows an override.

What follows depends on the outcome: an approved request gets an authorization number, and a denied request gets a denial rationale. The subskill also creates the provider notification letter and documents a complete audit trail.

According to the skill's README, AI-generated recommendations require review and confirmation by appropriate professionals before becoming final, and users may accept, reject or override any recommendation with documented justification.